# Comparison: the cookbook and quickstart versions of the self-hosted sandboxes

Anthropic's self-hosted sandbox examples for Claude Managed Agents, its hosted runtime for stateful, tool-using agents, moved from anthropics/claude-cookbooks to anthropics/claude-quickstarts. The table sets the old layout beside the new one.

| Item | Old version (claude-cookbooks) | New version (claude-quickstarts) |
|---|---|---|
| Cloudflare directory | `cf/` | `cloudflare-containers/` |
| Cloudflare worker directory | `cf-worker/` | `cloudflare-worker/` |
| Unchanged names | `daytona/`, `modal/`, `vercel/` | `daytona/`, `modal/`, `vercel/` |
| Added directories | not present | `docker-memory/`, `archil/` |
| `docker/` image | bundled `pymongo` | general-purpose, without `pymongo` |
| Minimum SDK version | 0.97 | 0.124 |

Only two directories were renamed, and both were the Cloudflare ones. The `docker/` name appears in both versions but refers to different contents. The cookbook image included `pymongo` to serve the MongoDB Atlas cookbook, and that image never left claude-cookbooks. It was relocated to `mongodb_on_cma/self_hosted_sandbox/`, beside the other support code for that notebook.

The SDK floor of 0.124 applies equally to `@anthropic-ai/sdk` and to `anthropic`. That is the version in which per-session secrets arrived.

One further difference concerns how the agent and the environment are defined. In the quickstart, both are files, and they are created with `ant apply`. Five of the providers are started by a webhook, and those five share a single agent-and-environment pair, which is kept in `webhook-demo/`.